**What validation and the scan leave unchecked**

Validation and the scan are the two automated checks of the Claude plugin directory. Validation runs when a developer selects **Validate** in the developer portal's submission form, and the scan runs after submission. Both check how the plugin is built. Neither checks whether the plugin helps the people who install it. That testing falls to the developer, who should do two things before submitting: test the plugin's output, and test how the plugin loads on the surfaces its users will use.